**Hi! First time building one of those little interactive widgets that show up in a Claude chat. I want my cards to have a drop shadow that matches Claude's look. Is there something built in for that?**

Yes. What you're building is called an MCP App, and Claude's host client automatically supplies it with style variables, which are CSS custom properties. Four of them are shadow tokens that hold drop-shadow values: `shadow-hairline`, `shadow-sm`, `shadow-md`, and `shadow-lg`.

You read a token with `var()` and two leading dashes, so the medium shadow is `var(--shadow-md)` and the large one is `var(--shadow-lg)`. The offsets and blur grow from `shadow-hairline`, the faintest, up to `shadow-lg`, so pick the one that matches how much lift the card needs.